Moving an integration from the Claude API to a cloud platform that offers Skills leaves most of what you learned intact, because the API details carry over. Two areas need checking first: how custom Skills are shared, called sharing scope, and the availability of the feature on that particular platform. Outside the API and cloud platforms, the same feature reaches Claude Managed Agents, Claude Code and claude.ai. Its name across all of them is Agent Skills.